**Version 0.3.7: the floor for Atlas keys in Voyage AI's Python library**

Version 0.3.7 is the earliest release of Voyage AI's Python library that you can use with a model API key issued by MongoDB Atlas. That key is the credential that gives access to Voyage AI embedding models. If a Python project has an older release installed, it needs 0.3.7 or something newer before authenticating this way. The package is published under the name `voyageai`, and this is the command that installs it:

```bash
pip install -U voyageai
```